Kofi, a data analyst, is asked to set up a spreadsheet that tracks the credentials in his organization's Claude Tag Bundle. He needs column headings before any data is loaded and does not want to guess them.

The Claude API's beta List Bundle Credentials endpoint, `GET /v1/organizations/claude_tag/bundles/{bundle_id}/credentials`, supplies the rows. In Anthropic's example response, a credential in the `data` array has eleven fields: `id`, `allowed_hosts`, `auth`, `bundle_id`, `created_at`, `display_name`, `last_used_at`, `path_prefixes`, `read_only`, `type` and `updated_at`.

Three of these do not fit a single cell directly. In the example, `allowed_hosts` and `path_prefixes` are arrays and `auth` is a nested object, so Kofi has to flatten them. He needs no column for a token or password, since the endpoint returns no secret.